`line_recommendation` and `line_bid_decision` are two per-line fields on the claude-for-manufacturing intake form. The first is `bid`, `no_bid` or null and applies to that line alone, because lines in one RFQ (request for quote) often deserve different answers. The second is required and takes `draft`, `confirmed` or `declined`. Only an estimator moves `line_bid_decision`, and the `quote-build` skill quotes a line only when its value is not `declined`.